# SEP-2575: The Proposal to Make MCP Stateless

SEP-2575, titled "Make MCP Stateless", is a Standards Track proposal for the Model Context Protocol (MCP). It was created on 2025-06-18 by five authors: Jonathan Hefner, Mark Roth, Shaun Smith, Harvey Tuch and Kurtis Van Gent. Van Gent also served as its sponsor. The matching pull request is #2575 in the `modelcontextprotocol/modelcontextprotocol` repository.

When the proposal was written, MCP was not stateless by default. The specification required an initialization handshake between client and server. That handshake set up session state, and the state lasted as long as the connection did.

The authors contrasted this with a truly stateless protocol, which they described as one in which every request is self-contained and can be understood in isolation. They considered such a protocol desirable for three qualities: simplicity, scalability and reliability.

To move MCP in that direction, SEP-2575 proposed making stateless operation the default. The handshake that established state would be removed, and discrete, stateless alternatives would take its place. A server could then process each request independently. The authors expected this step to simplify server-side logic and to pave the way for robust, scalable deployments.

SEP-2575 has reached Final status. It is kept as a historical record of the design as it was accepted, so changes made to the protocol after finalization do not appear in it. Anyone implementing an MCP client or server should take authoritative requirements from the current MCP specification and its changelog, and read SEP-2575 for the reasoning behind the design.